Lena develops an assistant for a construction firm. All her tests pass, but she suspects the agent is quietly improvising around things her tool cannot do.

The Summary field in the report of the Claude Cookbook "Tool evaluation" notebook, where the agent describes its own steps, exposes such detours. In the sample report (September 10, 2025), `claude-sonnet-4-6` solved a projectile task with a Python calculator that lacked trigonometry, square root and rounding. It substituted 0.7071 for cos(45°) and sin(45°), and it replaced `sqrt` with a power of one half:

```python
((70.71)**2 + (51.11)**2)**(1/2)
```

The tool returned 87.2475569858549, which the agent rounded by hand to `87.25`. That answer was correct, but it took 12 tool calls and 31.06s. Lena can run her own tool through the notebook and read the summaries of passing tasks as well as failing ones.